**Adding session transcripts to our Compliance API integration: new credential needed?**

*We already pull chat messages. Should I ask an owner to issue another key before I start?*

There's no need to ask. The Compliance Access Key you use for chat content, provided it carries `read:compliance_user_data`, also authorizes both session endpoint families. The local session endpoints return sessions that users run on their own machines or in Claude add-ins while signed in with a Claude Enterprise account. The remote session endpoints return sessions in the cloud, such as cloud Cowork sessions. One key and one scope cover both. Each family serves Claude Enterprise content only, so the key won't surface transcripts for Claude Console workloads or for Claude API workloads authenticated with an API key.